**Support reply: "Why is my SVG signed but my spreadsheet isn't?"**

Thanks for writing in about the two files your Claude API integration downloaded after a code execution run.

The signature on the SVG is a C2PA Content Credential. On the Claude API, supported image, video and audio files that Claude produces in the code execution sandbox carry one when you download them through the Files API. It happens without any change to your requests or your response handling, and the picture itself looks exactly as it would unsigned.

Supported formats include PNG, JPEG, GIF, WebP, TIFF, HEIC, AVIF, SVG, MP4, MOV, MP3, WAV, FLAC and M4A. Office documents such as your spreadsheet aren't supported formats for signing, and neither are PDFs or text files, so they arrive unsigned. Files you upload yourself are stored as-is, with whatever credentials they already carried.

You also asked what the credential contains. It is a cryptographically signed manifest embedded in the file's metadata. Anthropic is identified as the issuer, a timestamp is included, and the recorded action description reads: "Claude provided this file at the request of a user and may have created or modified the file contents." Nothing about you, your organization or your request is recorded.

To see it yourself, inspect the SVG with any C2PA-compatible tool, for example the open-source c2patool command-line utility. Use the file as downloaded. Converting it to another format, re-encoding it, taking a screenshot or running it through a metadata stripper removes the credential, which is why an unsigned file can still have come from Claude.